Sara maintains AWS permissions for a coaching platform and must decide exactly which bucket actions Zoom's role gets. The platform uses Cross Account Access, the IAM-role method for Zoom Video SDK's Bring Your Own Storage (BYOS), which writes cloud recordings directly to S3.

The Zoom plugin for Claude gives a policy with two statements. One allows `s3:ListBucket` and `s3:GetBucketLocation` on the bucket itself; the other allows `s3:GetObject`, `s3:PutObject` and `s3:DeleteObject` on the objects inside it, marked by the trailing `/*`. Sara replaces `your_bucket_name` in both resources.

```json
{
  "Version": "2012-10-17",
  "Statement": [
    {
      "Sid": "S3BucketList",
      "Effect": "Allow",
      "Action": [
        "s3:ListBucket",
        "s3:GetBucketLocation"
      ],
      "Resource": "arn:aws:s3:::your_bucket_name"
    },
    {
      "Sid": "S3ObjectAccess",
      "Effect": "Allow",
      "Action": [
        "s3:GetObject",
        "s3:PutObject",
        "s3:DeleteObject"
      ],
      "Resource": "arn:aws:s3:::your_bucket_name/*"
    }
  ]
}
```